**Automatic cleanup of Rejected sign-ins and Synced, not routed**

Rejected sign-ins and Synced, not routed are the two lists of unplaced users on the Identity and access page of Claude for Government. The first shows people who were turned away at sign-in, and the second shows directory entries not yet linked to an account. Both lists are maintained for the tenant administrator: once a person is placed in an organization, their entries in these lists are cleaned up automatically.